**My Claude data export arrived as several ZIP files. I was going to extract them all into one "claude-backup" folder to keep things tidy. Any reason not to?**

Yes: files with the same name may overwrite each other, so give every ZIP file its own folder when you unzip it.

There are two reasons you might receive more than one archive. Some newer chats may be placed in a separate ZIP file, and in those chats long tool results may be shortened and some details left out. A large export may also split its artifact list (artifacts appear in the export as links) across several ZIP files, whose parts may overwrite one another if extracted together.